Omar, a QA engineer at a threat-research platform, files a bug: a customer's overall standing says active while all three access levels beneath it say inactive.

That combination is valid on the Claude API's beta `BetaUserProfile`. The field `programs.cyber.status` summarizes standing in Anthropic's Cyber Verification Program. It is `active` when at least one tier is `active`, or when the profile has the program's access to earlier models. That access is not a tier. A profile with it alone looks like this:

```json
"cyber": {
  "requirements": null,
  "status": "active",
  "tiers": {
    "a": {"status": "inactive"},
    "b": {"status": "inactive"},
    "c": {"status": "inactive"}
  }
}
```

On a response that doesn't report tiers, the same profile reads `active` with `tiers` `{}`. Omar can close the bug. The `programs` field appears when no user-profiles beta header is sent and is absent under `user-profiles-2026-09-04` and earlier.